A game developer on Windows kept git on a studio file server and had added an entry like `\\server\tools\git` to his PATH. After updating, Claude Code no longer found that copy for its own git work. Claude Code 2.1.321 (November 9, 2026) changed how the Windows version locates programs it starts itself, git being one example. The search skips relative PATH entries, UNC entries (network paths that begin with two backslashes), and links that lead onto a network share. Creating a local link to the server's copy would not help him, since such links are skipped too. He needs git reachable through a PATH entry that is none of those three kinds. The same release made Claude Code pick up PATH changes from settings when it looks for these programs.